**Python code style of the Computer-Use Demo**

The Computer-Use Demo in anthropics/claude-quickstarts has a Python style defined in the repository's CLAUDE.md. Functions and variables use snake_case, and classes use PascalCase. Imports are ordered with isort using combine-as-imports. Tool errors use the custom `ToolError`. All parameters and return values get type annotations, and classes are written with dataclasses and abstract base classes.